**I'm new to Zoom apps and haven't quite nailed down what mine will do. I figured I'd just request a wide set of permissions now and sort it out later. Is that the recommended way?**

Not according to the `/setup-zoom-oauth` skill in the partner-built Zoom plugin for Claude, which is in Anthropic's knowledge-work-plugins repository. The permissions that an app requests through OAuth are called scopes, and the skill counts "Asking for broad scopes before confirming the exact workflow" as a common mistake.

Confirm exactly what your app's workflow is first. Then identify the minimum scopes for that user flow, which is the third step of the skill's workflow. It comes after determining the app model and who is authorizing whom, and after choosing the grant flow.